An agent that audits broken links across a city's tourism website runs on Claude Opus 4.8 with adaptive thinking. Its developer set `max_tokens` to 8,000 expecting the entire audit to stop there, yet the run made thirty tool calls and produced far more output.

On the Claude API, `max_tokens` is a hard limit for one request. Thinking and text share it, and Claude doesn't write past it. In a tool loop, where the app runs a tool and sends a new request, each request has its own limit, so the 8,000 applied afresh every time. The setting for a target across a whole agent loop is a task budget. The two serve different purposes: `max_tokens` stays as the firm ceiling per request, with room for thinking and text, and the task budget gives the full audit its target.